# Code review: matching plugin analytics rows to your own plugins

This Python helper takes a parsed response from the Claude API's Get Plugin Usage endpoint (`GET /v1/organizations/analytics/plugins`) and tries to group its rows by the ID that the Plugins API uses.

```python
def usage_by_id(body):
    return {row["plugin_id"]: row for row in body["data"]}
```

**Wrong key.** The name suggests an ID, but `plugin_id` currently repeats `qualified_plugin_name`, the plugin-plus-marketplace string such as `serena@claude-plugins-official`. The ID shared with the Plugins API is in `organization_plugin_id`. A future API version will move that ID into `plugin_id`, so the field's meaning will change, and the lookup should live in one place that is easy to update.

**Nulls collide.** `qualified_plugin_name` is null when it isn't known, and `plugin_id` mirrors it, so such rows overwrite each other in the dictionary. `organization_plugin_id` is nullable too: it is null when none of the organization's own plugins matches the row or when the ID is unknown. For a display label, `plugin_name` is always a string.

**Partial data.** The helper looks only at `data`, the array of `AnalyticsPluginActivity` rows on one page. The caller has to keep requesting until the opaque `next_page` cursor is null.

```python
def usage_by_id(pages):
    matched, unmatched = {}, []
    for body in pages:
        for row in body["data"]:
            key = row["organization_plugin_id"]
            if key is None:
                unmatched.append(row)
            else:
                matched.setdefault(key, []).append(row)
    return matched, unmatched
```

One caveat survives the fix. Usage reported for an `organization_plugin_id` may include other plugins that have the same name, so a matched figure is not guaranteed to belong to your plugin alone.